`allowed-tools` is the frontmatter field that lists the tools pre-approved for a Claude Code plugin slash command. Frontmatter is the group of settings at the top of the command file. The reference in example-plugin's `example-command.md` (anthropics/claude-plugins-official) notes that pre-approving tools this way reduces permission prompts. Its example command names four tools in a bracketed list:

```yaml
allowed-tools: [Read, Glob, Grep, Bash]
```